A platform engineer at an online retailer has Claude Code run a nightly dependency cleanup on cloud infrastructure. He searches the company's Claude Enterprise transcript export for those runs and finds none, although laptop sessions appear as expected.

This is a coverage boundary of the Compliance API. Neither the local session endpoints (sessions on users' machines) nor the remote session endpoints (sessions in the cloud) return Claude Code cloud sessions, unless the session belongs to a project in the new projects experience. Every run of a Claude Code cloud scheduled task is such a cloud session, so these endpoints usually leave it out.

A run that does belong to a project in the new projects experience can be returned, and the `project_ids[]` filter is the one to look at for that case. Coverage of the new projects experience is in beta.